**Before and after the sale: two Shopify skills compared**

Shopify Customer Support by Chatway, a plugin in the Claude marketplace for handling Shopify support, live chat and sales inquiries with AI, has two skills named for Shopify. They split along the point of purchase.

| | `chatway-shopify-pre-purchase` | `chatway-shopify-orders` |
|---|---|---|
| Stage | Before the customer buys | Once there is an order to ask about |
| Topics | Shop Pay, discount codes, product variants such as unavailable sizes | Orders, shipping and refunds |
| Typical cases | Unresolved pre-purchase questions in Chatway | "Where is my order?" conversations, unfulfilled orders, partial shipments, missing tracking, a missing order number |
| What it does | Finds the questions, groups them by what is blocking the customer, drafts follow-ups | Handles the questions in Chatway |

The division mirrors two claims in the plugin's listing. One says that the plugin identifies sales opportunities and questions about Shop Pay, discounts and product variants, which are the topics of the pre-purchase skill. The other says that it drafts personalized replies to order, shipping, tracking and refund requests, which are the topics of the orders skill.

A shopper asking why a size is unavailable therefore falls under `chatway-shopify-pre-purchase`, while a buyer who received only part of a shipment falls under `chatway-shopify-orders`. One limit applies to the plugin as a whole and so to both skills: it works with Chatway conversations and lacks direct access to live orders.